The "Email updates from Anthropic" setting is changed per Claude Enterprise organization, but it also matters for people who belong to several organizations. If any organization that a person belongs to as a member has the setting off, that person stops receiving Anthropic's emails about new features, tips, and occasional offers. A single organization with the switch off is enough.